**Before adding Zocdoc to Claude, I'd like some sense of scale. How many people rely on it?**

More than 20 million patients, according to Zocdoc's own listing in the Claude marketplace. The listing invites readers to "Join more than 20 million patients who trust Zocdoc to find and book care." That number describes patients who trust Zocdoc, and the listing does not present it as a count of people using the Claude plugin. The plugin brings Zocdoc into Claude, where a user can look for in-network doctors, compare ratings from real patients, and book an appointment in the chat.